Near-miss tool calls from Claude Sonnet 5.5 are occasional and come in two kinds. In one, the model calls a declared tool by a name that differs only in letter case, such as `bash` where the tool is `Bash`. In the other, it passes a known parameter under a slightly different name. The harness, meaning the code that executes the model's tool calls, shouldn't treat either as a fatal error. One option is to accept the call whenever the match is unambiguous.